Reading a cited trust provision in a brief, an advisor types, "Can you show me the page that came from?" A developer supporting her firm wants to know what should happen next.

The estate-and-tax-brief skill in Anthropic's Claude for Financial Advisors plugin gives Claude a procedure for requests to see what lies behind a citation. Claude is told to list this directory:

```
${CLAUDE_PLUGIN_ROOT}/providers/
```

If it holds a folder named for the system that gave the citation, Claude reads every file in that folder and follows what they say about showing a cited source. When no such folder exists, or nothing in it covers showing a source, Claude is to say it can't open the cited material from here and to give the citation and link as the brief carries them. The skill treats this as the advisor's request, and it adds nothing to the brief.